Olu's project already has a validation library installed, and he would like to reuse it to describe what Claude may pass into his inventory tracker. The tracker renders in Claude as an MCP App, and he is adding an app tool, which lets Claude change what the app shows while a user has it open.

Whether he can reuse the library depends on one requirement. The input schema passed to `app.registerTool` must be a schema object from a library that implements Standard Schema with JSON Schema output, such as zod 4.2 or later. With zod in TypeScript, the field looks like this:

```ts
inputSchema: z.object({ name: z.string().describe("The item to add") })
```

If his library doesn't meet that requirement, Olu can switch to one that does, or write JSON Schema himself with the `onlisttools` and `oncalltool` handlers. `app.registerTool` needs `@modelcontextprotocol/ext-apps` 1.7.0 or later, and app tools aren't available in every organization or conversation.